Seating charts from a wedding planning site sometimes come back unfinished, with `stop_reason` set to `max_tokens`. The site uses the Claude API with thinking, and its current workaround is to resend the same request and hope.

That stop reason means thinking and text together hit the limit. The right fix depends on whether the reasoning was useful:

- For a 200-guest reception with feuding relatives, the reasoning was needed, so raise `max_tokens`.
- For a dinner of twelve with no constraints, it wasn't, so lower effort, the setting that is raised or lowered for more or less reasoning.

A third case arises when thinking uses all of `max_tokens`. Resumable Messages fits here: it lets Claude continue the same reasoning in another request.